A product engineer at a furniture retailer has two search systems over the support manuals, one that finds passages by meaning and one that finds exact words. She has been writing rules to guess which one each customer question should go to, and the rules keep guessing wrong.

Hybrid search removes the guessing. In the strategy taught in Anthropic's Claude with Google Cloud's Vertex AI course, a retrieval-augmented generation (RAG) pipeline, which retrieves text for Claude to answer from, handles every question in three parts:

1. Run semantic search, which matches by meaning, on the user's question.
2. Run lexical search, which matches exact terms, on the same question in parallel.
3. Merge both result sets into a single, more comprehensive set.

The merged set gives better coverage than sending the question to only one of the systems.